**Q: I'm new to the quality side and keep hearing "validation" and "audit trail" in our AI planning meetings. What does Anthropic's life sciences guide expect for each?**

Both appear in Anthropic's Enterprise AI Transformation Guide for Life Sciences as things to build in from the start for Good Practice (GxP) expectations and 21 CFR Part 11, which applies to electronic records and signatures. Validation should be appropriate to the system's risk, and it should come with documented evidence that the system does what it is intended to do. Audit trails should show who did what and when. The guide names three qualities they need: they should be tamper-evident, attributable and readily searchable.